**`tools` and the system prompt for a user-messaging tool**

Adding a user-messaging tool such as `send_to_user` to an async tools application on the Claude Messages API involves two places in the request:

- **`tools`:** The tool is declared on the first request, just like the wait tool that Claude calls to pause for a slow result.
- **System prompt:** It instructs Claude to use the tool for reports that it gives before waiting on another call, and to answer in ordinary text whenever no call is running.

Async tools let an application mark a call `status: "running"` and send its result later.